"Teach Mode" is what Anthropic calls a demonstration pattern it uses internally in Claude in Chrome. A person records themselves performing a task, capturing screenshots, actions, and optionally voice narration at each step. That demonstration is then replayed as context when Claude executes the same workflow. Anthropic's May 13, 2026 guide to computer and browser use presents this "show, don't tell" approach as an alternative to iterating on text prompts until Claude gets a workflow right.